In a notebook on her workstation, a geologist is building a tool that turns field notes into tidy site reports, and her lab's Claude access runs through Amazon Bedrock's `bedrock-runtime` endpoint. She plans to use Claude Opus 4.6 from Python and needs the right install line.

The Anthropic Python SDK supports Bedrock, and this command installs it:

```bash
pip install -U "anthropic[bedrock]<2"
```

The `<2` bound keeps the package on the last major version before API version `2026-10-21`. That matters for her model choice. The latest SDK sends `2026-10-21` by default, Bedrock included, while Claude models numbered 4.6 or lower don't support it on Bedrock and can answer with a 400 error. She should keep the same bound wherever the tool's dependencies are installed, so a later install doesn't upgrade the SDK past it.